**Waiting for a person to approve a retry**

An internal tool shows a reviewer a Claude refusal from `claude-opus-5-6` and asks whether to try another model. If the reviewer clicks after 6 minutes, the credit is gone, because the clock started at the refusal and runs for 5 minutes. The retry then receives a 400 error or the reason `expired`, with no way to redeem. A click within the window works, and so do repeated attempts, unless the refusal happened in a message thread, where only 1 use is allowed. These limits belong to the fallback credit token (beta), returned as `stop_details.fallback_credit_token`.